**Port `53280` and its fallback in Claude Desktop**

Port `53280` is the port in Claude Desktop's default OAuth redirect URI for managed MCP servers, `http://127.0.0.1:53280/callback`. It isn't always free: another program may be using it, or Windows may reserve it. In that case Claude Desktop 20.24353.0 or later registers its own OAuth client with a different port. An administrator whose authorization server lets clients register themselves should therefore configure it to allow any port of `127.0.0.1`.